**Finding mail, events, and meeting slots from Claude Desktop**

A user who asks Claude to find an email in Outlook is served by `outlook_email_search` in Claude Desktop's local Microsoft 365 connector, and a lookup of calendar events goes through `outlook_calendar_search`. Scheduling has two separate read tools. Free meeting times come from `find_meeting_availability`. When the user names particular people and wants open slots for a meeting with them, the matching tool is `outlook_find_available_time`.